Priya runs the backend team at a logistics company and wanted her coding agent to handle their carrier integrations consistently. She asked an LLM, with no other input, to write instructions for working with shipping APIs. The draft told the agent to "handle errors appropriately" and "follow best practices for authentication", which changed nothing about its work.

She was creating an Agent Skill, a set of instructions in a `SKILL.md` file that an agent loads when the skill activates, and she had hit a common pitfall. An LLM asked to generate a skill without domain-specific context can rely only on its general training knowledge, so the procedures come out vague and generic. A skill gets its value from specific API patterns, edge cases and project conventions. Priya needs to give the LLM her team's carrier-specific material before asking it to write the skill.